**Poll for Work (Claude API, beta)**

Poll for Work is a beta endpoint of the Claude API with the route `GET /v1/environments/{environment_id}/work/poll`. It performs a long poll for work items in the queue of a self-hosted sandbox environment. A work item is a unit of work for the environment worker to execute in a self-hosted sandbox. The route has one path parameter, `environment_id`, a string that identifies the environment whose queue is polled. Direct calls are not needed, because the pre-built environment worker in the SDKs and CLI calls this endpoint automatically.